**Q: How should I organize my files before asking Claude Cowork to reconcile intercompany balances, and where do the results end up?**

Drag everything into one working folder and point Claude Cowork at it. The folder should hold both entity subledger exports, the FX rate sheet, your journal entry (JE) template, and last month's recon. A March folder such as `FY26-Close / Intercompany / March` might contain `subledger-US-mar.xlsx`, `subledger-EMEA-mar.xlsx`, `fx-rates-mar-2026.xlsx`, and `JE-template.xlsx`. Cowork reads its inputs from that folder, and it writes the matched workbook and the JE draft back to the same place, so the results sit next to the files they came from.